Under the title Human Review and Access Transparency, Enterprise Frontier Safeguards (beta) addresses two matters: which people at Anthropic review an organization's data, and what record the organization receives. The related setting is Anthropic Human Review. When it is on, a small, specialized Anthropic team can review what automated safety monitoring finds, and it can stay on only for a workspace on Anthropic-managed storage. Enterprise Frontier Safeguards requires the setting to be off.